**Disconnecting an app that a custom Claude for Android widget uses**

Disconnecting an app in Claude's Settings makes a custom Claude for Android widget that uses the app lose its saved data. A widget whose scheduled task was set up to read that app loses its saved data too, but the task keeps running. Data that a task took from other connected apps can stay until the widget is deleted. Custom home screen widgets are in beta on the Pro, Max, and Ultra plans.